**Learning names from whatever files pass by**

To show words in place of IDs, a bakery chain's developer builds a lookup table on the fly: each time an uploaded recipe sheet arrives with both an ID and a name, the pair gets saved. The table has gaps and sometimes disagrees with what the IT admin sees.

The name being saved is `label_name`, an optional field on Microsoft Purview sensitivity label entries in the Compliance API (beta, Claude Enterprise). It is whatever name the file stores, which isn't always the display name in Microsoft Purview. Files uploaded before December 9, 2026, have none, some newer files store none, and the Activity Feed never returns it.

A better table comes from Microsoft Purview: list your labels there to map each `label_id`, the label's GUID, to its display name. Every entry has a `label_id` to look up.